A developer building on the Claude API may want Claude to find tools and load them at the moment they are needed. On Claude Platform, that on-demand discovery and loading is provided by the tool search tool. Neighboring tools answer other needs: web fetch reads content from specific URLs, and code execution runs Python and Bash in a sandboxed container. For discovering and loading tools themselves, tool search is the feature to use.